**Which copy of your review instructions a Claude Code review uses**

Review instructions for `/code-review` in Claude Code come from the default branch on `origin`. The root file is taken as it stood at your last fetch, on Claude Code v2.1.333 or later. Instructions in subdirectories count too, for most subdirectories containing committed changes, provided you omitted the target or gave a commit range and are running v2.1.334 or later. In both locations, the file the review follows is named `REVIEW.md`.